League standings in a fantasy football app come from a player stats tool, and the Go developer wants executed code to call it while adding up scores. She added an allowed caller to the tool, but it is still the only entry in her `Tools` list.

Programmatic tool calling on the Claude API, where code run by the code execution tool invokes a custom tool, takes a pair of declarations. In the Go SDK, a tool that sets `AllowedCallers` sits beside `CodeExecutionTool20260120Param`, added through the `OfCodeExecutionTool20260120` union variant. The matching caller string is `"code_execution_20260120"`.

```go
Tools: []anthropic.ToolUnionParam{
    {OfCodeExecutionTool20260120: &anthropic.CodeExecutionTool20260120Param{}},
    {OfTool: &anthropic.ToolParam{
        Name:           "get_player_stats",
        InputSchema:    anthropic.ToolInputSchemaParam{Properties: map[string]any{"player_id": map[string]any{"type": "string"}}, Required: []string{"player_id"}},
        AllowedCallers: []string{"code_execution_20260120"},
    }},
},
```

This needs no beta namespace or header. A pending call comes back as a `ToolUseBlock`.